`srt-win.exe` is the Windows helper bundled with the npm package of Anthropic Sandbox Runtime (srt), a tool that enforces filesystem and network restrictions on processes at the OS level. Windows support is alpha. The helper launches a sandboxed command in two hops. First, its broker calls `CreateProcessWithLogonW` to start a runner as the `srt-sandbox` local account. Second, that runner spawns the target command under a restricted token inside a job object. The command therefore runs as `srt-sandbox`, not as the user who called srt.